**How can I take an organization plugin away from everyone in Claude Enterprise for a while, without destroying it?**

Use installation settings, which control who can use an organization-owned plugin. In the Plugins API, deletion is permanent, but these settings can be changed back.

1. Set the plugin's organization-wide installation setting to `not_available`.
2. List its settings with `GET /v1/organizations/plugins/{plugin_id}/installation_settings`. For each group setting, either remove it or set it to `not_available`.

The second step matters because a group's setting wins over the organization-wide value for that group's members. Writes go through `POST` and `DELETE` on `/v1/organizations/plugins/{plugin_id}/installation_settings/{target}` with the `write:plugins` scope. Issue them sequentially, never in parallel. These steps do not stop a plugin already in a Claude Tag Bundle from loading there.